What matters most to a bespoke tailoring house is that its chat feels like talking to a good shop assistant. A client mentions a summer wedding, later asks "would the lighter one crease?", and expects the assistant to know which fabric is meant. The developer is comparing language models and has been told that stiff, forgetful exchanges are unacceptable.

A priority on natural, nuanced conversation is among the considerations Anthropic names for choosing Claude over other LLMs (large language models) in customer support. Claude's sophisticated language understanding allows more natural, context-aware conversations, which Anthropic describes as feeling more human-like than chats with other LLMs.

The tailoring house's requirement matches that consideration, so the developer can shortlist Claude and build the chat on the Claude API. A useful next step is to outline the ideal client interaction, defining how and when clients will talk to Claude.